**Someone in standup mentioned "signatures" and "summaries" while talking about Claude's reasoning, and I just nodded along. What do those words attach to?**

Both are features of the blocks that carry Claude's thinking in a Claude API response. Those blocks come in two types, thinking and redacted thinking, and summaries and signatures are among the things to learn when you handle them.

The summary affects how you read your bill. Writing the summary of the thinking has no charge, but the full thinking is billed as output tokens, so `usage.output_tokens` doesn't match the text you can see. A thinking block from an earlier turn that stays in the context counts as input at the length of the full thinking, not of its summary.